Amara has just been handed a Gong access key and secret, along with a request from the customer success team to let Claude pull call summaries in their channels. She administers Claude for the organization but can't tell which settings page the credentials belong on.

They belong in Claude Tag's Gong connector. The steps are:

1. Go to **Organization settings > Claude Tag > Claude's connectors** (`claude.ai/admin-settings/claude-tag?access=connectors`).
2. Click **Add** and select **Gong**.
3. Fill in the connect form with the access key, the access key secret and the allowed websites, entering the company's own Gong API base URL on the **Advanced** tab.
4. Click **Connect** to save the connector.

Before the last step, Amara should remember that the first credential added for a service from this tab is on in every workspace and channel as soon as it's saved.